**Q: I expected separate user and assistant fields, but the Claude Cookbook's Pinecone notebook passes one string with "Human:" in it. Is that a mistake?**

No, that is how this recipe builds its prompts. "Retrieval-augmented generation using Pinecone" (February 18, 2024, Python) was written for the older claude-2.1 model and calls `client.completions.create` with a single string as `prompt`. The string begins with `\n\nHuman:` and contains a closing `\n\nAssistant:` turn. The answer prompt shows the shape, where `format_results` is the recipe's helper that wraps retrieved descriptions in `<search_results>` tags:

```python
def create_answer_prompt(results_list, question):
    return f"""\n\nHuman: {format_results(results_list)} Using the search results provided within the <search_results></search_results> tags, please answer the following question <question>{question}</question>. Do not reference the search results in your answer.\n\nAssistant:"""
```

The recipe's keyword prompt follows the same pattern and adds an opening brace after `Assistant:`.